Setting up Slack channels through the Claude Tag API (beta, Claude Enterprise only) can be throttled while your organization is still within its own rate limits, because Slack may limit the setup request's channel lookup. Your client doesn't need to work out who imposed the limit. Whether it came from Slack or from the Claude Tag API rate limits, the status is `429`, and `retry-after` holds the seconds to wait before sending the request again.